**Q: How should I think about cost limits in Claude Enterprise? I'd like to set the numbers once before launch and never touch them again.**

Plan to revisit them. Cost limits fall under the Spend decision, the fourth of the five Claude Enterprise rollout decisions. It settles two things: where caps sit, and who owns the escalation. Caps attach to groups, so your group structure has to be defined beforehand in the Structure & Identity decision. Caps also get tuned once usage appears, which means the values you pick before launch are a starting point. Along with the numbers, name the escalation owner as part of the same decision.